Action Items is section 8, the last in the Claude for Financial Advisors pre-meeting template. It is a table with columns for number, action, owner and due date, and its heading marks it "draft — confirm in meeting". A footer follows: "Prepared with Claude for Financial Advisors. For internal use; run client-facing excerpts through /compliance before sharing."